**Same role, new candidates, every Friday**

A call centre supervisor is hiring team leads all quarter and holds a panel discussion at the end of each week. Every time, he sets up the same grading criteria and repeats the same directions before Claude Cowork can summarize the feedback.

Someone who runs interview debriefs every week can create a Claude Cowork project from the role folder. The role folder is the folder on his machine that holds the scorecards, the competency rubric and the interview plan for that job. Once it is a Cowork project, the rubric and instructions stay attached, so he doesn't have to supply them again. Cowork reads from the folder and writes each debrief brief (where the panel agreed, where it split, what to resolve) back to it.